Shortly after an Access Transparency event appears, its index may be ahead of the newest signed checkpoint of the beta transparency log, so it cannot be verified against that checkpoint yet. Anthropic's scheduled verifier notes the event and carries on without failing. A later run verifies it when a covering checkpoint exists, and a delay longer than 24 hours turns it into a failure. `axt-verify run` labels an event in this waiting state Pending.